**`mcp__visualize__show_widget` and drawings in conversations**

`mcp__visualize__show_widget` is the name to add to the managed-configuration key `disabledBuiltinTools` to turn drawings off in Claude Desktop on third-party (3P). Drawings are the charts, diagrams, and question forms that Claude can produce in a conversation without an approval prompt. Each one appears in a frame that the app serves itself, and they require Claude Desktop 19.9903.0 or later. Setting `disableNonessentialServices` to `true` does not turn them off.